`developerSegments` is the pseudocode variable in which the Claude Code ROI guide (Anthropic's claude-code-monitoring-guide repository) groups Claude Haiku's analysis of developer prompts by `user.account_uuid`, with four metrics per developer. Segments that have improvement areas are then mapped to training modules to give customized recommendations.

```
developerSegments = analyzePromptPatterns(userPromptEvents)
  .groupBy(user.account_uuid)
  .calculateMetrics([
    "avgPromptQuality",
    "dominantTaskCategory", 
    "skillLevel",
    "improvementAreas"
  ]);

// Generate customized training recommendations
trainingRecommendations = developerSegments
  .filter(segment => segment.improvementAreas.length > 0)
  .map(segment => ({
    userId: segment.user.account_uuid,
    recommendations: segment.improvementAreas.map(area => trainingModules[area])
  }));
```